Fourteen tools appear in the tool list of one memory plugin in the Claude marketplace. Four have names ending in "memory": `archive_memory`, `unarchive_memory`, `get_memory` and `update_memory`. Two begin with "handoff": `handoff` and `handoff_resume`. The other eight are `forget`, `goodbye`, `hello`, `list_recent`, `recall`, `remember`, `search` and `whoami`. Together these 14 make up the tool list of Vertiso Memory, a memory layer for AI agents.